**I'm using `voyage-code-4` for code search in a Claude coding agent, and 1024 dimensions is more than I'd like to store. Do I need a different, smaller model?**

No, the same model can return shorter vectors. Voyage AI models that support multiple output dimensions, including `voyage-code-4`, generate Matryoshka embeddings, which hold coarse-to-fine representations within a single vector. The default for `voyage-code-4` is 1024 dimensions, and it also supports 256, 512, and 2048.

To receive shorter vectors directly from the API, pass `output_dimension`. With the `voyageai` Python package:

```python
import voyageai

vo = voyageai.Client()
embd = vo.embed(
    ["Sample text 1", "Sample text 2"],
    model="voyage-code-4",
    input_type="document",
    output_dimension=256,
).embeddings
```